**Mid-session in the Claude Code terminal. How do I send it to the desktop app?**

Type this command in the terminal session:

```text
/desktop
```

What happens next depends on how you signed in. With a Claude subscription, Claude Code saves the session, opens it in the Claude Desktop app, and exits. With a Claude Console account or an API key, Claude Code first asks what to open in the app, such as a copy of your session or a new session.

The command works on macOS, Windows, and Linux outside WSL. ARM64 Windows, Linux, and Console or API key sign-ins each have a minimum Claude Code version, and the command isn't available on a third-party provider or in a Claude apps gateway session.